The implementation guidelines of the Model Context Protocol (MCP) address a limit: MCP enables arbitrary data access and code execution paths, yet cannot enforce its security principles at the protocol level. Implementors therefore SHOULD build robust consent and authorization flows into their applications, provide clear documentation of security implications, implement appropriate access controls and data protections, follow security best practices in their integrations, and consider privacy implications in their feature designs.